Every Monday, Kofi's manager asks two things about the company's Anthropic organization: how much activity there was overall, and how it breaks down by person. Kofi has been pasting the answers into an email by hand, and he would like a Rust job to collect them.

Two analytics calls in the Anthropic Rust SDK match the two questions. For the overall view, `client.organization().analytics().summaries().list(SummaryListParams)` calls `GET /v1/organizations/analytics/summaries` and returns `Page<AnalyticsSingleDayActivitySummary>`. For the view by user, `client.organization().analytics().users().list(UserListParams)` calls `GET /v1/organizations/analytics/users` and returns `Page<AnalyticsUserActivity>`. Those types are what Kofi gets by awaiting each call, and each method takes its own parameter type.

```rust
// summary_params: SummaryListParams -> Page<AnalyticsSingleDayActivitySummary>
client.organization().analytics().summaries().list(summary_params).await

// user_params: UserListParams -> Page<AnalyticsUserActivity>
client.organization().analytics().users().list(user_params).await
```